**We have plenty of throughput headroom on Claude Opus 5.5. I assume that carries over when we point production at Claude Fable 5.2?**

That assumption doesn't hold. Claude Fable 5.2 has its own rate limit, separate from the one for Claude Opus 5.5, and its token limits are lower at each tier. Headroom measured on `claude-opus-5-5` therefore says little about what `claude-fable-5-2` allows at the same tier. Look up your Claude Fable 5.2 rate limits and compare them with your peak token volume before you move production traffic, since a load that fits under the Claude Opus 5.5 limit might not fit under the lower one.